**Q: I'm setting up Claude Code plugins for our company for the first time. What marketplace setup do most organizations use?**

Most organizations allow two marketplaces (catalogs that Claude Code installs plugins from): the official one, `anthropics/claude-plugins-official` on GitHub, and their own. They also register both so that every machine has them. Both steps go in managed settings, the policy that every machine in the organization reads. `strictKnownMarketplaces` allows the sources, and `extraKnownMarketplaces` registers them:

```json
{
  "strictKnownMarketplaces": [
    { "source": "github", "repo": "anthropics/claude-plugins-official" },
    { "source": "github", "repo": "your-org/your-marketplace" },
    { "source": "skills-dir" }
  ],
  "extraKnownMarketplaces": {
    "claude-plugins-official": {
      "source": { "source": "github", "repo": "anthropics/claude-plugins-official" }
    },
    "your-marketplace": {
      "source": { "source": "github", "repo": "your-org/your-marketplace" }
    }
  }
}
```

The `skills-dir` entry isn't a marketplace. It keeps the plugins that users store under `~/.claude/skills/` or a project's `.claude/skills/` loading.